"Did the bot keep up during release week?" a mobile team lead asks after a hectic launch. She has been scrolling through closed pull requests and counting by hand those that received an automated review each day.

Claude Code Review reports that number directly. On its analytics dashboard at claude.ai/analytics/code-review, the section named **PRs reviewed by Code Review** gives a daily count of pull requests reviewed over the selected time range. She selects the release week and reads the count for each day.

The unit here is pull requests. A repository set to **After every push** runs a review on each push, so one pull request can receive several reviews. To see review runs, she turns to the **Repository breakdown** section of the same dashboard, which counts PRs reviewed, comments resolved, and review runs per repository.